`claude_plugin_archive_accessed` should not be treated as a complete download log. The Compliance API Activity Feed emits it when the archive of a member-owned plugin is downloaded in a Claude Enterprise organization, but a record of the download is not guaranteed. It is also the single exception among reads: no other read through the Plugins API is recorded on the feed.